During a cloud cleanup, the platform team for an internal document-search tool finds an Amazon S3 bucket that no Claude workspace uses anymore. Someone opens a ticket to remove the bucket and its IAM roles that afternoon.

The bucket served as customer-owned storage for Enterprise Frontier Safeguards (EFS, in beta), and the Admin API shows it as `draining`, the status that follows the last detach. Both the bucket and Anthropic's access to it must remain until the delete of its External Storage, Anthropic's record of the bucket, has finished. Starting the delete isn't enough.

Some organizations can't perform that delete. On Claude Platform on AWS, for example, a storage destination can't be deleted once a workspace has used it. A team that can't delete the External Storage talks to its Anthropic account team before removing Anthropic's access.